**Briefing: who the Send plugin for Claude is meant for**

Send, a plugin in the Claude marketplace that publishes HTML made in Claude as a sharable link, names seven intended audiences in its listing: sales and sales engineers, founders, consultants, agencies, educators, real estate professionals and creators. The listing gives each group its own set of tasks.

- **Sales and sales engineers** can deliver technical presentations that explain products or services to customers, respond to a request for proposal (RFP), write technical documentation for products, and quote prices, credit terms and bid specifications.
- **Founders** can develop communications materials, advertisements, presentations and public relations initiatives, along with offering documents and marketing materials.
- **Consultants** can document findings, prepare recommendations, create client presentations of plan details, and draw charts and graphs for technical reports.
- **Agencies** can develop graphics and layouts for product illustrations and company logos, write slogans for packaging, brochures and promotional material, develop advertising campaigns and write press releases.
- **Educators** can produce teaching or training materials such as handouts, study materials and quizzes, as well as lesson plans and curricula.
- **Real estate professionals** can prepare representation contracts, purchase agreements, closing statements, deeds and leases, and advise on market conditions, prices and mortgages.
- **Creators** can write stories, articles, editorials and newsletters, edit copy for clients, develop story or content ideas, maintain online help documentation and write blog entries.

All of these uses are the listing's own description of the plugin.